A sell-side analyst reads in a memo from Claude that a biotech likely faces an added safety study, with 12–18 months of delay and $40–50M in cost. She is tempted to cut her estimate that afternoon.

She should check first. The study, its cost and the timeline slip are Claude's inference from two separate disclosures, not quoted facts. A follow-up makes Claude show its work:

```
Show me the exact disclosure on page 187 of the 10-K and the R&D guidance change in the 10-Q that the safety-study finding rests on. Quote both passages, then walk through the inference step by step so I can check it against the filings.
```

Then she opens the 10-K to the cited page and the 10-Q to its R&D guidance line, and confirms that both say what the memo says before the finding moves her position.